**On the Claude API I enable on-demand compaction with a beta header. Same approach on Bedrock's `bedrock-runtime`, with Claude Mythos 5?**

Both parts differ. On Amazon Bedrock (`bedrock-runtime`), on-demand compaction, which returns a conversation summary when you send the `compaction` parameter, is in beta and available through the InvokeModel API. You send the `compact-2026-09-04` beta in the request body.

Claude Mythos 5 is also absent from the `bedrock-runtime` list. The supported models are Claude Fable 5.2, 5.1 and 5; Claude Mythos 5.2 and 5.1; Claude Opus 5.6, 5.5, 5, 4.8, 4.7 and 4.6; Claude Sonnet 5.6, 5.5, 5 and 4.6; and Claude Haiku 5.5. For a Mythos model on this path, choose Claude Mythos 5.2 or 5.1.